**The life of a cache entry: what is held, where, and for how long**

When Claude's prompt caching stores a prefix, it keeps two things. The first is a KV (key-value) cache representation of the cached content. The second is a cryptographic hash, which serves as the cache key, so that only a request with an identical prompt up to the cache point can reach the entry. Both are held in memory for the cache's TTL (time to live) and are promptly deleted once it expires. The prompts themselves and Claude's outputs are not stored under this handling.

How long the TTL runs depends on the setup. The standard minimum lifetime is 5 minutes, refreshed whenever the cached content is used, and a 1-hour lifetime is also offered. Managed Agents, where prompt caching is in Beta, caches without any opt-in: the feature is always on there, entries get 5 minutes by default, and the reads and writes appear in the session's usage.

Two eligibility statuses describe the data handling, and the endpoint they apply to is `/v1/messages`.

*Zero data retention (ZDR).* Prompt caching is eligible, whether it is automatic or uses explicit breakpoints. The eligibility has a qualifier, which is that restrictions apply to Covered Models. Raw text can also be kept when a model's own data retention requirements apply, or where it is needed to comply with law or combat misuse.

*HIPAA.* The status is Eligible, which means prompt caching is eligible for HIPAA readiness on that same endpoint.